**Q: Before I file tickets with our platform team: what access do I need to set up Claude Code GitHub Actions with a cloud provider?**

Ask for access on two sides. On GitHub, you need admin access to the repository where the Claude Code GitHub Action runs, so that you can install a GitHub App and add secrets. In your cloud account, you need permission to create identity resources, and these depend on the provider:

- **AWS (Amazon Bedrock):** IAM roles and OpenID Connect (OIDC) identity providers
- **Google Cloud (Agent Platform):** Workload Identity Federation resources and service accounts
- **Azure (Microsoft Foundry):** Microsoft Entra applications

Those resources let your cloud trust the OIDC token that GitHub issues to the workflow. Claude model access on the chosen provider is a separate prerequisite.